Players of an interactive fiction game see a story stop mid-sentence. The studio's Python handler for payment failures catches `PaymentRequiredError`, the Anthropic SDK's class for a `402`, yet it never ran, and logs show HTTP `200`.

The game streams from `/v1/messages` with linked billing, the Claude Platform OAuth beta feature that bills a customer's Claude organization. When billing becomes unavailable after Claude starts a streamed reply, the status is already `200`. The failure arrives inside the stream as an `error` event with these values:

| Field | Value |
| --- | --- |
| `error.type` | `billing_error` |
| `error.details.error_code` | `linked_organization_billing_unavailable` |

The SDK's class for a `402` doesn't catch it, so the studio must handle the in-stream error separately. Usually the customer's credit ran out, though a suspension can also cut a reply, so the studio asks the customer to buy credits or check their account.